Worktrees give each Claude Code session a separate git checkout, so parallel sessions each edit their own copy of the files. Running parallel sessions with worktrees covers three things: starting Claude in an isolated checkout, controlling what gets copied into that checkout, and cleaning up afterward. Use them for sessions you run yourself.